**Does a message thread take its own snapshot of the files in the conversation?**

No. A message thread on the Messages API (beta, header `message-threads-2026-08-12`) stores the conversation so that continue requests can send only the new messages, but it holds files by reference. The thread points at each file and depends on that file still being there. Keeping the files available is your job, and it covers every file the conversation uses, not just those mentioned in the newest message. If a report was attached on turn 2 and the agent is now on turn 30, the report still belongs to the stored conversation and must remain available, even though your small continue requests no longer mention it.